Patients' appointment questions aside, a veterinary clinic's chat tool mostly writes long pet-care plans, and each owner's conversation lives on a message thread through the `thread` field. One plan is refused by claude-sonnet-5-6, and the developer wants another model to handle it.

The request enables Resumable Messages (Claude API beta, header `resumption-2026-10-08`), and `stop_details.resumption` shows `available_on_other_model` with a token. On a message thread, this retry has to carry the full conversation. There are two ways to send it: in a new create request, or in a request without `thread`.

The usual retry steps still apply. The request goes out within 5 minutes, sets `resumption.token` to the token, sets `model` to one that a fallback credit retry allows, and leaves `fallbacks` out. The thread rule holds whether the other model takes over the turn or starts it again.